**Q: Where do I send users so they can approve my Zoom app, and what do the query parameters mean?**

In User OAuth 2.0, the Zoom flow for acting on behalf of individual users, you redirect them to Zoom's authorization URL. The Zoom plugin's Authentication Guide, in Anthropic's `knowledge-work-plugins` repository, gives this form:

```
https://zoom.us/oauth/authorize?response_type=code&client_id={clientId}&redirect_uri={redirectUri}&state={state}
```

It takes four parameters. The value of `response_type` is always `code`. For `client_id`, supply the client ID of your OAuth app. The `redirect_uri` must match a URI registered for the app. Finally, `state` is a random string that provides protection against CSRF (cross-site request forgery).